**What Anthropic's deprecations cover**

Deprecation on the Claude API applies to two kinds of things. Models are the familiar case: a deprecated model still functions but gets a recommended replacement and a retirement date. Request parameters are the other case, and Anthropic occasionally deprecates one that no longer applies to current models. `temperature`, `top_p` and `top_k` are the example; API version `2026-10-21` removed them, with prompting as the recommended replacement.